**Request and Response pattern (MCP 2026-07-28)**

Request and Response is one of the core message patterns in the Model Context Protocol (MCP) specification, revision 2026-07-28. The client sends a JSON-RPC request, and the server answers it with a result or an error. While the request is in flight, the server MAY send notifications scoped to it, such as `notifications/progress` and `notifications/message`. Sending them is optional.